Proxy Mail QA is a plugin listed in the Claude marketplace. It provides test inboxes, meaning email addresses used for testing an app, and those inboxes are meant for four kinds of message that an app sends: sign-up emails, login-code emails, magic-link emails and password-reset emails. The plugin's marketplace page carries an "Add to Claude" button for adding it.